**Moving a Java credential from the command line to the environment**

A process's command line may be visible to other people with accounts on the same machine. An application started with its Claude API key in a `-D` flag could therefore expose that key. The Anthropic Java SDK offers environment variables for the same values: `ANTHROPIC_API_KEY` for an API key and `ANTHROPIC_AUTH_TOKEN` for an access token. When you switch, remove the flag as well. With both present, the SDK takes the system property (`anthropic.apiKey` or `anthropic.authToken`) over the variable that corresponds to it.